On Claude's Team and Enterprise plans, editing Google files from Claude depends on an owner or primary owner acting first to enable the feature. Once that is done, a user turns on the relevant connectors. These are Anthropic's Google Docs, Sheets, and Slides connectors, which were in beta as of October 6, 2026.